**`--add-dir` in Claude Code**

The `--add-dir` flag adds working directories in which Claude can read and edit files during a Claude Code session. It takes one or more paths and validates that each one exists as a directory.

```bash
claude --add-dir ../apps ../lib
```

What the flag grants is file access. Claude Code doesn't discover most `.claude/` configuration stored in the added directories, so don't expect that configuration to take effect. Most network paths, such as `\\server\share`, can't be added with this flag.